**Q: Claude Code is warning me about a prompt injection, but the text it points at isn't from any file or website I gave it. Should I paste it back and explain that it's safe?**

Don't paste it back. Look at what the warning names. If that text is context Claude Code adds to the conversation automatically, and not file or web content, update from your shell and then retry:

```bash
claude update
```

The same fix applies when Claude refuses a request because of a suspected injection in that automatically added context. Should the warning come back after you update, report it instead of putting the flagged content into your prompt; `/feedback` is the reporting command inside Claude Code. Before v2.1.201, Sonnet 5 refused some requests in the same way.